# Onboarding note for teams calling the Claude Tag API from C#, Go, Java or PHP

Welcome to the integration team. Before you write code, confirm two things: the Claude Tag API is available only to Claude Enterprise organizations, and it is a beta whose header value is `experimental-claude-tag-2026-10-21`.

You will work with six settings. A request can include any of them, since each is optional, and every response contains the full set.

The spelling depends on your SDK language, so don't copy identifiers between services without checking:

- **JSON names:** `enabled`, `instructions`, `model`, `environment_id`, `guest_policy`, `reply_mode`.
- **C# and Go:** `Enabled`, `Instructions`, `Model`, `EnvironmentID`, `GuestPolicy`, `ReplyMode`. The object that holds them is `Settings`.
- **Java:** `environmentId`, `guestPolicy`, `replyMode`.
- **PHP:** `environmentID`, `guestPolicy`, `replyMode`.

Java and PHP differ by one letter: Java ends the environment name with a lowercase `d`, and PHP with a capital `D`.

Requests from colleagues usually arrive in a different vocabulary, because an organization owner can change the same six settings in claude.ai under **Organization settings > Claude Tag**. Translate the labels on a channel's page like this:

| A colleague mentions | They mean | It controls |
| --- | --- | --- |
| Enable Claude Tag in this channel | `enabled` | Whether Claude is on |
| Channel instructions | `instructions` | Guidance Claude reads in every session |
| Model | `model` | The default model for new and running sessions |
| Environment | `environment_id` | Where sessions run |
| How should Claude work in channels with guests | `guest_policy` | What Claude does while a Slack guest is present |
| How Claude participates | `reply_mode` | How Claude takes part in the channel |

A ticket that says "change How Claude participates" therefore means `ReplyMode` in a Go service and `replyMode` in a PHP one.